**Error: `its marketplace entry path does not stay inside the marketplace directory`**

Claude Code reports this error at plugin install when a marketplace was added as a bare `marketplace.json` URL and the entry in its `plugins` array has a relative-path `source` such as `./plugins/formatter`. With a URL-hosted marketplace, Claude Code downloads only the catalog file, not the directories around it. There are two fixes. Give every entry a source that can be fetched on its own, such as a `github` repository or an `archive` URL, or move the marketplace into a git repository so Claude Code clones the whole tree.